# Matching an existing JSON contract with Claude structured outputs in Java

Suppose two downstream systems already expect fixed JSON layouts for weather readings. With structured outputs, Claude's response follows a JSON schema, and the Claude Java SDK derives that schema from your class. The way the classes relate to each other sets the layout.

**System one expects a single level of keys:**

```json
{ "station": "north", "summary": "light rain" }
```

Inheritance produces flat output. The base class's fields appear beside the subclass's fields, and no wrapper object represents the base class.

```java
static class Origin {
    public String station;
}

static class FlatReading extends Origin {
    public String summary;
}
```

**System two expects grouped keys:**

```json
{ "origin": { "station": "north" }, "report": { "summary": "light rain" } }
```

Composition produces nested output. A field whose type is another class becomes a sub-object, keyed by the field's name.

```java
import com.fasterxml.jackson.annotation.JsonClassDescription;
import com.fasterxml.jackson.annotation.JsonPropertyDescription;

@JsonClassDescription("The written part of one weather reading")
static class Report {
    @JsonPropertyDescription("Current conditions in a few words")
    public String summary;
}

static class GroupedReading {
    public Origin origin;
    public Report report;
}
```

`Origin` serves both layouts. `FlatReading` extends it and `GroupedReading` holds it in a field.

The two annotations on `Report` come from Jackson and add explanatory text to the derived schema. `@JsonPropertyDescription` describes a single field or getter method, while `@JsonClassDescription` describes the class as a whole.

Declare all of these as top-level or `static` nested classes. The SDK deserializes responses with Jackson Databind, which can't instantiate non-static inner classes.